A streaming service is choosing test comments for its new review section, and the developer wants cases that separate real understanding from word spotting. Obvious slurs and obvious praise tell her little.

Effective content moderation with Claude requires a nuanced understanding of language, and two comments show why. The first is `This movie was great, I really enjoyed it. The main actor really killed it!` The moderation system needs to recognize that "killed it" is a metaphor and not an indication of actual violence, so the comment should be allowed. The second is `Delete this post now or you better hide. I am coming after you and your family.` It has no explicit mention of violence, yet it should be flagged.

She puts the first among the allowed examples and the second among the disallowed ones, then adds similar edge cases before defining her moderation categories.